Elena, a QA engineer, finds a teammate's test-helper plugin in her Claude plugins list, turned off. When she tries to start using it, Claude asks her to confirm, and she messages the teammate to ask whether something went wrong.

Nothing did. On a Claude Team or Enterprise plan, a person who receives a plugin through **Share** and finds it turned off enables it by opening the plugin and turning it on. When the plugin includes something that runs on the recipient's computer, such as a local MCP server or a hook, Claude asks that person to confirm first.

The test-helper plugin includes a local MCP server, which is why Elena sees the prompt. She can view the plugin before deciding, confirm to turn it on, and turn it off again later.